**Organization sign-in enforcement and unreadable managed settings**

Organization sign-in enforcement in Claude Code changed with version 2.1.247, released August 26, 2026. When the administrator's managed settings could not be read, Claude Code exited at start. This held even if host-supplied settings or per-user Windows registry settings were present.